A written design philosophy is interpreted visually by the next Claude, so it should leave that Claude creative room. This rule is the "artistic freedom" principle. The goal of the whole exercise is an art object rather than a document with decoration added, a rule known as "pure design." Both principles belong to the canvas-design skill that Anthropic publishes in its anthropics/skills repository on GitHub.